**I manage our Claude Code deployment and don't want users running setup diagnostics from inside a session. Can I remove /doctor?**

Set the environment variable `DISABLE_DOCTOR_COMMAND` to `1`. That hides `/doctor`, the setup checkup skill, and also hides its alias `/checkup`. It suits managed deployments like yours, where users shouldn't run setup diagnostics from a session. Under the `env` key of a `settings.json` file it looks like this:

```json
{
  "env": {
    "DISABLE_DOCTOR_COMMAND": "1"
  }
}
```

There is one limit to know about: the variable affects only the in-session skill. The `claude doctor` command, typed in a terminal, still runs with the variable set.